**registry.indications**

`registry.indications` is a list in `project.json`, the configuration file of Anthropic's Clinical Trial Forecast skill, that helps define the searches building the evidence base. The trial's own indication comes first. Up to 2 others may follow, but only if they hold precedent trials the forecast needs, for example a neighbouring indication where the same class ran phase 2 and phase 3. Each entry includes a `ctgov_condition_query`, a ClinicalTrials.gov condition query specific enough that a pull stays in the hundreds.